**Troubleshooting: a follow-up question loses its context (Claude Agent SDK, Python)**

*Symptom.* A script asks a research agent "What are the top AI startups?" and gets an answer. It then asks "How are they funded?", and the agent has no information about which companies "they" refers to.

*Cause.* The script sends each question through the `query()` function. That function creates a single-turn, stateless interaction: calls are independent of one another, and nothing from a previous query is remembered. This is how `query()` is designed to work. It is the wrong tool for multi-turn investigations that build on earlier findings, for refining first results step by step, and for complex analysis that needs context to persist.

*Fix.* Send both questions through one `ClaudeSDKClient`, which maintains conversation history across multiple queries:

```python
from claude_agent_sdk import ClaudeAgentOptions, ClaudeSDKClient

messages = []
async with ClaudeSDKClient(
    options=ClaudeAgentOptions(
        model="claude-opus-5-5",
        allowed_tools=["WebSearch"],
        setting_sources=[],
    )
) as research_agent:
    await research_agent.query("What are the top AI startups?")
    async for msg in research_agent.receive_response():
        messages.append(msg)

    await research_agent.query("How are they funded?")
    async for msg in research_agent.receive_response():
        messages.append(msg)
```

The names are easy to confuse. The standalone `query()` imported from `claude_agent_sdk` keeps no state. The `research_agent.query()` method above belongs to the client, and its messages are read with `receive_response()`. Both questions run inside the same `async with` block, so the funding question is asked with the first exchange in the conversation history.